The cost endpoint of the Usage and Cost Analytics API reports what an organization spent across a date range, and it can group that spend by member. In spend management for Claude Enterprise it serves as the first step, because it shows which members deserve attention. The second step belongs to the Spend Limits API, where `GET /v1/organizations/spend_limits/effective` returns the limit that applies to each of those members. The Spend Limits API is offered to Claude Enterprise organizations only and is not available to Claude Platform (Claude Console) organizations.